Mechanics at a chain of garages upload photos of worn parts, and an interactive assistant built on Claude identifies them with a parts-lookup tool. The developer now wants to rerun last year's photos overnight at lower cost, reusing the same request settings.

The Message Batches API on Claude Platform processes Messages API requests asynchronously at 50% of standard prices, and most Messages API features carry over, including vision, tools and caching. The photos and the tool definition can stay. Some settings can't be part of a batch request, however, and have to be removed from the copied configuration:

- `stream`
- `speed`
- `fallbacks`
- `max_tokens: 0`
- async tools, meaning the wait tool or `status` on a `tool_result`

If the interactive assistant sets `stream` to show replies as they are written, the overnight version leaves that field out and reads each finished result after the batch ends.